**Halfway through a refactor over SSH, Claude Desktop put up a card titled `Session was interrupted`. Do I need to open a whole new session?**

You can continue from the one you have. The card means that the session stopped, for example because the Claude Code process on the remote machine ended. Select **Try again** on the card, or send `continue` as a message in the conversation.

There is one exception, so read the card's text before you act: if it says to send your message again, do that instead of selecting **Try again** or sending `continue`. When the same card keeps coming back in your SSH session, get Claude Desktop's logs to troubleshoot it.